Oleksandr is writing a typed client wrapper for his team and wants to describe each query option correctly, including allowed ranges. He has reached the call that shows where a federation rule is enabled.

The Claude API's beta List Federation Rule Workspaces endpoint (`GET /v1/organizations/federation_rules/{federation_rule_id}/workspaces`) defines two optional query parameters. `limit` is a number giving results per page, with a default of 20, a minimum of 1 and a maximum of 100. `page` is a string, an opaque cursor taken from a previous response's `next_page`.

Both are accepted, yet neither has any effect on this endpoint: all workspace enablements arrive in one response and `next_page` is always `null`. Oleksandr marks both options as having no effect in his wrapper. He also notes that callers need an `org:admin` OAuth access token, since Admin API keys are not accepted.